**Moving files between Claude Code and connectors**

Sending a local file to a connector, and saving a file that a connector offers, became possible in Claude Code 2.1.354 on December 21, 2026. Sending needs a connector that supports it, and Claude asks before it sends the first file to each one. Saved files go under `~/.claude/projects`, in `connector-downloads`. The terminal, the desktop app and VS Code are supported, while `-p` is excluded. On Team and Enterprise, an owner has to turn on File transfers.